**`thread` and refusal retries on another model**

`thread` is the request field used with a message thread, and it needs special handling when a refused turn moves to another model under Resumable Messages (Claude API, beta). The retry must contain the full conversation. Send it either in a new create request or in a request without `thread`. This holds for both forms of retry: the one where the other model takes over the turn, and the one where it starts again.